Fast mode for Claude models is available on the first-party Claude API, Google Cloud Vertex AI and Microsoft Foundry. It is not supported on Claude Platform on AWS or Amazon Bedrock. Claude Opus 5.6 has no fast mode unless the Fast Mode docs page lists it. Vertex AI limits fast mode to Claude Fable 5.2 and Claude Mythos 5.2, adding Claude Opus 5.6 only if that same page lists it for Vertex.